Fatima leads a small engineering team at an events company and must justify a sprint item: changing how their tool server tells the assistant that its input was rejected. Her manager wants concrete reasons.

Model Context Protocol (MCP) proposal SEP-1303 (created 2025-08-05, Final) supplies them. It lists four benefits of reporting validation failures as Tool Execution Errors, which are tool results with `isError: true` that get forwarded to the model:

1. Higher task completion rates, because models can self-correct without human intervention.
2. A better user experience, with fewer failures and faster task completion.
3. Use of model capabilities, since the proposal says modern LLMs excel at understanding and responding to error messages.
4. Fewer API calls, because models correct themselves on the first error and retry less.

Her team should take the exact requirements from the current MCP specification, because SEP-1303 is kept as a historical record.